**Q: What's the practical difference between `invoke_model` and `messages` for Bedrock on self-hosted Claude Managed Agents?**

They are the two values of `inference.api` (`CMA_INFERENCE__API`), a `bedrock`-only setting that picks which Amazon Bedrock API carries the server's model calls. The default is `invoke_model`. Three things differ:

| | `invoke_model` | `messages` |
| --- | --- | --- |
| API | The default Amazon Bedrock API for the server | The Claude in Amazon Bedrock (`bedrock-mantle`) endpoint |
| Default `inference.model_id_prefix` | `us.anthropic.` | `anthropic.` |
| Permissions for the server's AWS role | `bedrock:InvokeModel` and `bedrock:InvokeModelWithResponseStream` | `bedrock-mantle:CreateInference` |

The prefix is the text that the server puts before each model ID. If you move to `messages`, update the server's AWS role too, because that API needs `bedrock-mantle:CreateInference` in place of the two `bedrock:` actions.